**Q: I'm curious what approved supports actually look like on the page. Can you give me some concrete ones from Anthropic's ELA differentiation guidance?**

The ELA reference of the `k12-lesson-differentiation` skill lists acceptable scaffolds for below-level students. One is chunked reading with guided annotation cues, for example: "As you read this paragraph, mark: the main idea (circle), one piece of evidence (underline), one word you don't know (?)". Another is vocabulary support, which means 3–5 pre-taught key terms defined in student-friendly language and available during both reading and writing. A third is a graphic organizer matched to the literacy task, such as a story map for narrative reading comprehension.